**Sorting Claude for Government usage and cost rows**

Unless told otherwise, a usage request lists rows by total tokens in descending order. A chronological listing takes `order_by=time` plus `order=asc`, and sorting on time does nothing unless `time_bucket_width` splits the rows by day or hour. Usage rows can instead be ranked by `output_tokens`, `uncached_input_tokens`, or `requests`, and cost rows by `amount`. The sort key is the `order_by` parameter of the Analytics API (beta); the direction, `desc` or `asc`, is its `order` parameter.

```
group_by[]=actor&order_by=output_tokens&order=desc
```